**Test a Telemetry Destination (beta Claude API)**

Test a Telemetry Destination checks an OpenTelemetry destination registered for an organization:

```
POST /v1/organizations/telemetry_destinations/{destination_id}/test
```

This beta Claude API endpoint sends one test span, named `anthropic.test`, to the destination with its registered headers. The span goes out once, with no retries, and the endpoint reports the destination's answer. Callers should wait 10 seconds between tests of one destination, because a request that comes sooner may be answered with status 429.